**Getting a Windows-deployed policy to Claude Code in WSL2**

An organization may deploy its Claude Code managed policy on Windows while its developers run Claude Code inside WSL2, for example to use Bash sandboxing. For the WSL2 installation to read that policy, an administrator adds a key on the Windows side, either in the Windows managed settings file or in the HKLM registry. The key is `wslInheritsWindowsSettings`, and its value must be `true`.